You can see what a coordinator tells its subagents and what they send back, yet the subagents' own threads never show up. That is expected when a multiagent Claude Managed Agents session is followed in a terminal with the `ant` CLI, since the terminal view of `ant beta:sessions connect` is limited to the primary thread, where coordinator and subagent messages are included. Following all threads requires the browser viewer:

```sh
ant beta:sessions connect sesn_011CZkZAtmR3yMPDzynEDxu7 --web
```